**The URL is /workspaces/{workspace_id}/members/{user_id}, so I pass both IDs positionally in that order, right?**

No. In the Anthropic Python SDK's nested beta organization methods that take two IDs, the child resource ID is the positional argument and the parent ID is keyword-only. The signature `remove(user_id, *, workspace_id)` shows this: anything after the `*` must be passed by name. For a workspace member, the user is the child. Under `service_accounts.workspaces`, the workspace is the child and the service account is the parent. The `list` and `add` methods work differently, taking the parent ID as their positional argument.

```python
client.beta.organization.workspaces.members.remove(user_id, workspace_id=workspace_id)
client.beta.organization.service_accounts.workspaces.remove(
    workspace_id, service_account_id=service_account_id
)
client.beta.organization.workspaces.members.list(workspace_id)
```